When an equity-research team wants an overview, landscape, peer comps and ideas shortlist for a sector or theme, Anthropic's `anthropics/financial-services` repository has a Claude Managed Agent template for the job. The request goes in as a steering event, `Primer: <sector or theme>, angle: <text>`, which names the subject and the angle. Among its three worker subagents, only note-writer has `Write`; sector-reader and comps-spreader do not. The template is called `market-researcher`, and like the repository's other agents it drafts work for review by a qualified professional rather than making investment recommendations.